**Updating after an earlier setup template notice**

An earlier setup template notice from **Test setup** or the activate request means that a Google Cloud customer-owned bucket for Enterprise Frontier Safeguards (beta) needs the current Terraform file.

1. Add Anthropic's new accounts wherever you listed its accounts.
2. Click **Finish setup** in the Claude Console, enter your project's ID, and download the file over the old one.
3. Run `terraform init`, then your apply command with the same values.
4. Wait 10 minutes, then test or activate again.

Answer `no` and contact your Anthropic account team if the plan fails or would destroy or replace anything.